Results on one research task had reached a plateau until a model approached the problem along a completely different axis than human researchers or other models had taken, lifting the numbers well past that level. The same model posted new best scores on the customer's research suite, and the customer considered it stronger at creative problem solving. In the customer's testimonial on the Claude Platform page, that model is Claude Fable 5.1.